Large tokens and small tokens each give a language model something different. A token is the model's smallest individual unit, ranging from a word down to a character or, for Unicode, a byte. Larger tokens improve data efficiency during inference and during pretraining (the initial training on a large unlabeled corpus of text), and they are used when possible. Smaller tokens let the model handle words that are uncommon or that it has never seen.